OpenTelemetry tracing on the Claude Platform, the feature for tracing Claude requests, works with any OpenTelemetry-compatible tool, according to Anthropic. The company made this statement in the changelog entry announcing the feature's general availability. In the same entry, Anthropic said that setup guides come from its partners, writing that it works "with setup guides from our partners."